**Q: What metadata goes on a SKILL.md resource in MCP? And on the skill's other files?**

For each `skill://<skill-path>/SKILL.md` resource, SEP-2640 (the Model Context Protocol Skills Extension proposal, created 2026-04-23, status Final) makes three recommendations:

- `mimeType` SHOULD be `text/markdown`.
- `name` SHOULD come from the `name` field in the file's YAML frontmatter. It will equal the last segment of `<skill-path>`, the path locating the skill's directory.
- `description` SHOULD come from the frontmatter's `description` field.

For `skill://acme/billing/refunds/SKILL.md`, the resource's `name` would be `refunds`. The skill's remaining files, such as scripts, references and examples, are separate resources, and each uses the `mimeType` appropriate to its own content.